**Making app previews work behind a TLS reverse proxy**

Hannah administers a shared test box where a reverse proxy terminates TLS for every service. She put the MCP Inspector web client behind it, and developers report that their MCP Apps (tools that carry UI) never render in the Apps tab.

The sandbox URL is plain `http` by default, which an `https://` page blocks as mixed content. Hannah sets `MCP_SANDBOX_FULL_ADDRESS`, and `MCP_APP_ORIGIN_FULL_ADDRESS` for the app origin listener, to the public `https://` address at which the browser reaches each one:

```bash
MCP_SANDBOX_FULL_ADDRESS=https://sandbox.example.com \
MCP_APP_ORIGIN_FULL_ADDRESS=https://apps.example.com \
npx @modelcontextprotocol/inspector
```

Neither value may share an origin with the Inspector UI. If she reused the UI's own origin for either variable, the Inspector would ignore that value with a warning. The sandbox listens on port `6275` by default and the app origin on `6278`.